AI clients need a way to communicate with data and tools that sit outside them, and an open standard exists for that purpose. Its name is MCP. Fastmail, which lists an MCP server for its customers in the Claude marketplace, states in that listing that the standard is open and is not bound to a single AI provider.